**Q: My manager wants a one-paragraph justification for whichever Claude model we pick. What should that paragraph actually cover?**

Build it around three criteria: capabilities, speed, and cost.

Capabilities means the features your application needs from the model. List them first, since they tell you what a candidate must be able to do. Speed is how quickly the model has to respond inside your application, so state the requirement your product really has. Cost is your budget, and it has two parts: what you spend during development and what you spend on production usage. A justification that counts only one of those is incomplete.

Choosing a Claude model is a matter of balancing all three, so the paragraph should say where your project stands on each.